**Measuring AI search visibility from within Claude**

A person who wants to measure how a brand appears in AI-generated search answers, and then improve it, can find a plugin for that purpose in the Claude marketplace. The listing opens with the line "Measure and improve AI search visibility in Claude." The plugin comes from Markifact and is named AI Search Visibility by Markifact. Its page is at https://claude.com/marketplace/plugins/ai-search-visibility-by-markifact.